Monthly Claude API credits on a Claude Team plan are pooled: the credits for every seat go into one shared monthly balance rather than separate per-seat balances. That pooled balance is capped at $500. Claude API usage is never charged to the Claude plan itself, so the Team plan bill does not pick up charges for it.